**Q: I was picturing all the charts gathered into an exhibits block at the end. Is that how Anthropic's initiating-coverage skill lays out its report?**

It does the opposite. The first assembly principle in the skill's Task 5 (Report Assembly) reference, found in the equity-research plugin of anthropics/financial-services, says charts should be interspersed throughout the text, not grouped. A good equity research report is described as "text-dense with lots of illustrating images", with a target density of 60-80% page coverage. Every page should have both text and visuals, the guide figure is a minimum average of one chart per page (25-35+ charts), and tables should break up large text blocks.